Fifteen words is the most that a decision's question may take in an html-plan page, and it is written in the opening paragraph element of the decision form. A second rule covers the inputs: a control name used for one decision cannot be reused for another control elsewhere on the page. Both rules govern `doc-ask`, a block of the html-plan plugin in Anthropic's claude-plugins-community repository. This question has eight words:

```html
<p>Should a failed send retry on its own?</p>
```